**Pull requests that pass without being scanned**

A passing result doesn't always mean that a scan took place. A draft pull request from a branch of your repository goes through with no scan until it is marked ready for review, and a pull request from Dependabot goes through with no scan too. Both behaviors apply when a repository uses the sample workflow for the GitHub Action of the Claude Security plugin for Claude Code, whose pull request review is in beta.